**Q: Since Claude's web fetch tool is free, there's no reason to limit how much it pulls in, correct?**

The tool has no additional charge, but the content isn't free. Fetched content that joins the conversation context is billed at standard token costs, and a 500 kB research paper PDF runs to about 125,000 tokens.

The safeguard is the `max_content_tokens` parameter. Set it to a limit that suits your use case and budget, so that an inadvertent fetch of something large doesn't consume excessive tokens. In the Messages API it goes on the `web_fetch` tool definition in `tools`. In Managed Agents it goes on the agent toolset's `web_fetch` entry.